# Troubleshooting: the prompt asks Claude for invoice fields, but the request defines no shape

**Symptom.** A Python service sends invoice text to `claude-opus-5-6` on the Claude API with the instruction to extract the data, and the developer wants the answer in a fixed shape that code can consume. The request contains the instruction but no schema.

**Cause.** Structured outputs work from a JSON schema, a formal description of field names and types, that the developer includes with the request. Claude's response then follows that schema. A request that sends no schema is not using the feature.

**Fix.** In the Anthropic Python SDK, describe the shape as a Pydantic class and hand it to `client.messages.parse()` through `output_format`:

```python
import anthropic
from pydantic import BaseModel


class Invoice(BaseModel):
    invoice_number: str
    total_amount: float


client = anthropic.Anthropic()
invoice_text = "Invoice #12345 Total: $500.00"

response = client.messages.parse(
    model="claude-opus-5-6",
    max_tokens=4096,
    output_format=Invoice,
    messages=[
        {"role": "user", "content": f"Extract invoice data from: {invoice_text}"}
    ],
)

print(response.parsed_output)
```

**Checks to run afterwards.**

1. Confirm that the method is `client.messages.parse()` and that `output_format` names the Pydantic class.
2. Look in the right place for the result. After a `parse()` call with `output_format`, the extracted data is the `parsed_output` attribute of the response.
3. If the service later switches from Opus to a Sonnet or Haiku model, pick one that supports structured outputs. On the Sonnet side those are `claude-sonnet-4-6`, `claude-sonnet-5`, `claude-sonnet-5-5` and `claude-sonnet-5-6`; on the Haiku side they are `claude-haiku-4-5-20251001` and `claude-haiku-5-5`.